**How long you have to decide about personal Claude data**

Thirty days is the minimum time a person gets to decide what happens to the data in a personal Claude account tied to a work email. The count runs from the day the organization's admin starts the process, and the actual deadline may be later. Word arrives through two channels: a message by email and a notification inside Claude itself. Both are triggered by a Claude Enterprise domain claim, the process that closes personal accounts on the company's email domain.